"Will people trust these visualizations?" was one of three open questions at the start of a health data pilot. Another asked if staff would actually use the visualizations when making program decisions, and the remaining one asked if Claude could produce high-quality ones efficiently from tally-sheet data in inconsistent formats. Kristy Crabtree described these questions in explaining that the International Rescue Committee treated its pilot with Claude as an experiment.